Two names are on the whiteboard at a boat rental marketplace: `dock_status` and `dock-status`. The team is about to give Claude access to its berth availability tool and treats the choice as a matter of taste.

With an MCP tunnel in Claude Enterprise, the choice has a technical consequence. The tool is a Model Context Protocol (MCP) server, and a route in the tunnel's configuration points to it. The route name matches the subdomain of the connector URL. A wildcard certificate doesn't cover an underscore, so with `dock_status` Anthropic rejects the proxy's certificate, and the proxy logs `tls handshake failed` on each request to that route.

Pick `dock-status`. If the underscore version is already live, rename the route with hyphens, apply the change, and add the connector with the new URL, because the URL changes with the name.